Terminal49 is a plugin listed in the Claude marketplace on claude.com. Its subject is ocean freight, and its listing sums up the job in one line: "Track ocean shipments and containers". A user who wants it can add it to Claude directly from that listing, which carries an "Add to Claude" link that opens in a new tab.